Backing up before a Claude Cowork task means placing a copy of each irreplaceable file somewhere Cowork can't reach. A cloud backup, a separate folder or a drive that isn't connected all serve. The files to protect are those that matter and can't be regenerated, such as old client deliverables or contracts that can't be re-issued. Claude won't delete anything without asking first, but a user who clicks through the wrong confirmation still loses the file.